Uplift and transform modernizations are handled differently in Anthropic's guide "How to prepare for AI-driven code modernization projects." An uplift is a same-stack version bump; parity is checked against the original codebase, and the original test suite can be the core of the certificate, the conditions every change must meet. A transform is a cross-stack rewrite that keeps behavior fixed. Parity is again measured against the original codebase, but the original test suite rarely runs on the new stack. Replay of production traffic, differential testing between old and new, and a prod-parallel deployment do most of the work instead.